# How organization policy affects leaving an EFS bucket

An organization that uses Enterprise Frontier Safeguards (EFS, in beta) can have a policy that constrains its storage. When an Amazon S3 bucket is retired through the Claude Admin API, the policy can stop two different calls, so it is worth reviewing before either is sent.

**The detach.** The detach request sets `inference_data_privacy.safeguards_storage` to type `internal` and `inference_data_privacy.human_review` to type `enabled`. A policy requiring customer-owned storage, or one requiring Anthropic Human Review to be off, makes Anthropic reject that request for a workspace that keeps Sealed Safety Data. The error is `workspace_policy_violation`, and the remedy is to change the policy and then send the request.

**The delete.** The External Storage, Anthropic's record of the bucket, is deleted in the Python SDK like this:

```python
import anthropic

client = anthropic.Anthropic()

deleted = client.beta.organization.external_storage.delete(
    "estrg_01SDCCSbTxrXDpWc1phhtcfK"
)
print(deleted.id)
```

While the policy lists the bucket, Anthropic refuses this call. Take the bucket out of the policy to clear the block.

**Outcomes that come from status instead.** An `active` bucket's record can't be deleted. A record in `pending_configuration` or `available` is deleted immediately, provided the policy doesn't list the bucket. For a `draining` bucket, the opening call comes back as a 400 with `external_storage_in_use`. The next step is to get the External Storage and look at `status.removal_started`. With `false`, follow the instructions in the error's message. With `true`, the removal has begun and is irreversible.